Lucia founded a two-person startup and, back on her Pro plan, shared a Claude Code session as **Public** with an outside advisor. After hiring, she upgraded to a Team plan. The advisor now writes that the link he bookmarked refuses to load.

The plan change explains it. When you share a **Public** link and then upgrade to Team or Enterprise, that link starts following the sharing rules for Enterprise and Team accounts. Those accounts offer only **Private** and **Team** visibility, where members of your claude.ai organization may be able to open the session, and a cloud session also requires access to each of its private repositories through a connected GitHub account. The advisor is outside Lucia's organization, so he falls outside those rules, and other earlier recipients may be shut out for the same reason.